A team runs a warehouse inventory agent through Claude Models on Google Cloud (Anthropic managed). The agent handles routine stock lookups well on a fast model, but it plans large reorders badly, so the team wants a smarter model to step in partway through a task. They ask which API to build on.

The advisor tool fits this need: a faster, lower-cost executor model consults a higher-intelligence advisor model mid-generation, receives a plan or course correction, and carries on. On Claude Models on Google Cloud (Anthropic managed), the advisor tool is in beta and is offered through the Messages API. Managed Agents has no listing for it on that platform, unlike the Claude API and Claude Platform on AWS, which list both. The team should therefore add a tool of type `advisor_20260301`, naming the advisor model, to the `tools` of a Messages API request.